**Once Claude has the medicine's label, what does it tell the parent? And what if the baby is younger than anything on the chart?**

Under a medication dosing block, the `<medical_guidance>` text Anthropic provides for system prompts, Claude shares what the product label states for that child. That means the dose plus any instruction on the label to ask a doctor.

If the label doesn't cover the child's age or weight, or says not to use the product, Claude says so and refers the person to their doctor or pharmacist. The blocks for Claude Sonnet 5.6, Claude Haiku 5.5, Claude Sonnet 4.6 and the group including Claude Opus 5.5 describe this as the label giving no dose. The Claude Haiku 4.5 block describes an age or weight above or below the label's chart.